The siege skill of the math-proof plugin treats a result file as a complete proof of the goal when it proves last round's missing statement exactly as stated and the chain needs nothing further. The missing statement is the one unproved step in the judge's derivation, called the chain. In that case the judge records the [GOAL] line as PROVED, or REFUTED for a disproof. It then composes verify queries that carry the whole chain, including the cited entries' arguments and the new proof, each spliced from its answer file.